**How long is Anthropic's life sciences AI Adoption Assessment, and what do I get at the end?**

It has nine questions. The AI Adoption Assessment, found on Anthropic's Life sciences AI adoption index page on claude.com, asks about areas such as executive commitment, data infrastructure and regulatory readiness. Your answers produce an AI adoption score that shows where your organization lines up. That score then determines the roadmap you receive, which consists of insights and next steps specific to your stage. Three stages are named: building the foundation, running early pilots, and being ready to scale.